**I copied `period=["monthly"]` from my lookup code into the call that sets a cap. Same argument, same format, isn't it? Python SDK, Claude Enterprise.**

The name is the same, but the shape changes between these two Spend Limits API methods. On `client.beta.organization.spend_limits.effective.list`, which reads the caps that apply to members, `period` is a filter and takes a list. On `client.beta.organization.spend_limits.set`, which writes one member's override, `period` is a single string.

```python
client.beta.organization.spend_limits.effective.list(
    user_ids=["user_01AbCdEfGh"], period=["monthly"]
)

client.beta.organization.spend_limits.set(
    scope={"type": "user", "user_id": "user_01AbCdEfGh"},
    amount="500000",
    period="monthly",
)
```

Drop the brackets in your `set` call. Both methods work for Claude Enterprise organizations only and use an Enterprise Admin API key.